Claude Opus 4.8, model ID `claude-opus-4-8`, appears in the Claude Models API with `max_input_tokens` of 1000000 and `max_tokens` of 128000. Its `capabilities` mark image input, structured outputs, thinking and effort as supported, and the effort levels `low` and `max` are among those available. Thinking is broken down by type, as this part of the `capabilities` object shows: `adaptive` is supported and `enabled` is not.

```json
{"thinking": {"supported": true, "types": {"enabled": {"supported": false}, "adaptive": {"supported": true}}}}
```